The JSON:API envelope is the `data` wrapper around payloads in part of the Datadog API. According to the Datadog API reference in the `datadog-api` skill of Anthropic's claude-tag-plugins repository, v2 collection endpoints (incidents, users, downtime, notebooks, spans) use it: a single payload has `type` and `attributes` inside `data`, and lists put an array there. The v2 logs and events searches are different and use a flat shape.

```
{"data": {"type": "...", "attributes": {...}}}   # envelope
{"data": [...]}                                  # envelope on lists
{"filter": ..., "page": ...}                     # v2 logs/events search
```